**Q: How large is the Zoom Accounts API, and how is it divided up?**

As inventoried in the Accounts reference of the Zoom plugin for Claude (in Anthropic's repository anthropics/knowledge-work-plugins), the Zoom Accounts API has 59 endpoint operations. An operation is one HTTP method on one path, and those 59 are spread across 46 path templates, since some paths accept more than one method. They are grouped under 6 tags:

| Tag | Operations |
|---|---|
| Accounts | 11 |
| Dashboards | 26 |
| Data Requests | 5 |
| Information Barriers | 5 |
| Roles | 8 |
| Survey Management | 4 |

Dashboards is the largest group with 26 operations, and Survey Management is the smallest with 4.